A Claude API request that uses tool search has to leave some tool loaded up front, and the search tool itself should never be deferred. Its entry carries no `defer_loading` flag:

```json
{
  "type": "tool_search_tool_regex_20251119",
  "name": "tool_search_tool_regex"
}
```

Applying `defer_loading: true` to the whole `tools` array, search tool and all, stops the request from being processed. The API answers with status 400, error type `invalid_request_error`, and the text "At least one tool must have defer_loading=false. All tools cannot be deferred."